Priya runs sales operations and has a list of forty prospective customers. She wants to check many firms at once, pull key performance indicators (KPIs), and then look closely at a few. She asks whether a business-data connector for Claude has tools for both the batch work and the close look.

The Speeda connector, listed in Claude's marketplace, has tools for looking up companies and their KPIs. Two carry "bulk" in their names, which matches her long list: `bulk_lookup_companies` and `bulk_lookup_kpis`. Two are named for one company at a time: `fetch_single_company` and `fetch_kpis_by_single_company`. The remaining company tools are `fetch_company_report`, `get_company`, `get_company_industries`, `get_company_issues` and `get_company_issue_by_id`. Priya can see all nine among the tools on the listing at claude.com/marketplace/plugins/speeda, where the "Add to Claude" button adds the connector.